**I'm new to coding with agents. Am I right that Anthropic's code review webinar covers checking work before you even open a pull request?**

That's right. Among the announced topics of "How the Claude Code team does code review," Anthropic's webinar scheduled for November 18, 2026, is how to verify work before a pull request exists. Two means are named. One is checks that Claude can run. The other is a fresh-context review of the diff, the diff being the set of lines that a change adds, removes or alters. Both come ahead of the pull request, the point at which a change is submitted for review and merging.